The presync report is what the `tres-erp-rule-suggestions` skill of the TRES Finance plugin calls the ground truth for validating ERP rules. The skill tells Claude to export this Tres Finance report twice: before designing rules, to understand the current state, and after applying rules, to validate coverage. It names three key signals to read in the report: `no_account_matched` errors, the `COA Mapping Rule` distribution, and the net balances of clearing accounts.